**Which tools does the Signeasy plugin give Claude for working across contracts, such as searching or counting them?**

The Signeasy listing in the Claude marketplace includes five tools with contracts in their names, plus one for repository filters:

```
signeasy_query_contracts
signeasy_count_contracts
signeasy_aggregate_contracts
signeasy_get_contract_details
signeasy_get_contract_field_values
signeasy_get_repository_filters
```

The names of the first three point to querying, counting and aggregating contracts, which is the cross-contract work you asked about. The next two are named for retrieving contract details and contract field values. The last, `signeasy_get_repository_filters`, is named for getting repository filters.